How a $2 billion venture fund turned Claude Cowork into shared firm infrastructure is the subject of a customer Q&A published by Anthropic. The person interviewed is Partner Jackie Vullinghs, who described the rollout of Cowork, Claude's agentic tool for non-technical knowledge work, across the fund's teams. The fund in question is Airtree, which invests in founders from Australia and New Zealand and counts Canva, Airwallex, and Linktree among more than 130 portfolio companies.